Scattered content, awkward collaboration, weak version control and unclear status management were the complaints about running Model Context Protocol (MCP) proposals, or SEPs, through GitHub issues. A proposal's text could be split among issues, linked documents and pull requests; several contributors editing a long specification in an issue body was hard; issues did not match Git-managed files for versioning; and status transitions were not clearly tracked. These four challenges motivated SEP-1850, "PR-Based SEP Workflow", accepted on 2025-11-28.